**How does the Claude for commerce shopping agent connect to my systems, and could it end up charging a customer by mistake?**

All access goes through one backend interface, and you write the implementation. In Claude for commerce, the open-source commerce agent blueprint, that interface sits over six kinds of service on your side: catalog, cart, preferences, order, policy, and fulfillment.

As for charges, the interface has no method that places an order, and none that moves money. The shopping agent can look up products, put them in the cart, and hand the customer off to your checkout, but the interface gives it no call for completing a purchase or taking payment. The customer confirms the checkout summary in your app.